A product manager at a consulting firm is planning a quarter of internal tooling and wants ideas for what an add-on inside Zoom's email tab could do for consultants. She would like a concrete list to bring to her engineers.

The Zoom Mail reference in the partner-built Zoom plugin for Claude (Anthropic's knowledge-work-plugins repository) names five use cases for Zoom Mail plugins, which are apps built with the Zoom Apps SDK that run inside the Zoom Mail tab. Email templates insert pre-built templates into a message. A signature manager provides dynamic email signatures. Meeting links are Zoom meeting links inserted automatically. CRM integration pulls contact info into emails. Translation translates email content.

For consultants who schedule many client calls, the meeting links case fits directly, and those writing to clients abroad would look at translation.